**Q: So with Claude Ship, code could land without any human having looked at it. Is that accurate?**

It is, under a condition. With Claude Ship, a change can merge without a person's review if your team's approval policy and rules allow it. Your organization's settings and GitHub branch rules determine what merges. The approval policy is the file your team writes in the repository, which the Claude Approvals agent applies; that agent is designed to approve only the changes the policy allows. PR Steward, the other agent, is designed not to approve or merge pull requests. Whether a person reviews a change before merge thus depends on how the policy, settings and branch rules are written.